**The analyzer's role in an eval hill-climbing round**

Each round of `/claude-api hillclimb` needs a source of ideas for improving the Claude-powered app under test. In one example approach, that source is a fresh analyzer. It reads the train traces and proposes one change. Claude applies the change, reruns the whole eval set and posts a status table, and the run stops at an agreed cap such as 8 rounds.

*Its reading material is limited.* Eval cases are split into train cases, read while iterating, and test cases, whose change from the starting point is the result that counts. The starting run is stored in `baseline/`, where `traces/<id>_rep<k>.json` keeps the full transcript of every case, one file per rep (repetition). The same directory holds `results.jsonl`, one JSON object per case and rep, and `summary.json`, the per-variant header. Although traces exist for all cases, only the train ones are handed to the analyzer.

*The territory is agreed in advance.* Before any file is touched, the user approves a scope table with two columns, "will change" and "won't touch." It lets the user see at a glance exactly which files and knobs the loop has in play.

*Its proposals have a minimum size.* An eval has a noise floor, below which a real effect cannot be told apart from run-to-run variation. The example approach uses rounds only for changes big enough to rise above it. Rewriting a section or adding a rule meets that bar, while rewording one line does not.

*Its early targets vary.* The first rounds of the example approach sample different levers, namely tool descriptions, the system prompt and `effort`, to discover where the headroom lies.